A video publishing service gives Claude a custom tool that renders clips on another system. When a render completes, the developer's first draft puts its output in the answer to Claude's most recent call, which happens to be the pause request.

Async tools on the Claude Messages API (Claude Opus 4.8 and newer) match each result to its call by `tool_use_id`. The render call, `toolu_01`, was first answered with `status: "running"`. Its late result, meaning any later result for that call, is a second `tool_result` block reusing `toolu_01`. The call to the `wait` tool, which Claude makes when it has nothing else to do or say, is answered under its own ID:

```json
{ "role": "user", "content": [
  { "type": "tool_result", "tool_use_id": "toolu_02", "content": "A result arrived." },
  { "type": "tool_result", "tool_use_id": "toolu_01", "content": "Render finished." }
] }
```